# Design note: a beta message can have no content

The Claude API SDK releases that send API version `2026-10-21` split `BetaMessageParam` into a union of `BetaUserMessageParam`, `BetaAssistantMessageParam`, and `BetaSystemMessageParam`. Content is optional on the system type. Any function that accepts a beta message of unknown role therefore has to allow for missing content, and each language expresses the absence differently.

**TypeScript (`@anthropic-ai/sdk` v1).** The `content` property can be `undefined`. Code that rules out a string and then assumes an array misses that third case, so test for the array directly:

```typescript
const types = Array.isArray(message.content) ? message.content.map((block) => block.type) : [];
```

The indexed type `BetaMessageParam["content"]` also includes `undefined`. When a variable only ever holds the content of a user or assistant message, declare it as `BetaMessageContentParam`.

**C# (`Anthropic` v13).** `BetaMessageParam.Content` can be `null`. The union exposes `Role` and `Content` for reading only, and `Role` holds a `BetaMessageParamRole` (a `MessageParamRole` outside beta). To work with the class for one role, use `TryPickUser`, `TryPickAssistant`, `TryPickSystem`, `Switch`, or `Match`. A `with` expression belongs on that class, since the union's two properties can't be set.

**Java (SDK v3).** In beta, `content()` returns an `Optional<BetaMessageContentParam>`. The non-beta method returns a plain `MessageContentParam`. `role()` behaves as it did in v2. The accessors `_role()`, `_content()`, and `_additionalProperties()` now live on the role's class, which you reach through `asUser()`, `asAssistant()`, or `asSystem()`.

A shared helper, such as one that logs block types, can either handle the empty case or narrow the message to a user or assistant role before touching its content.